**Q: I'm building a diagnostics overlay on the Zoom Video SDK for Web. Where do frame rate, resolution and packet loss come from, and how do I separate outgoing video from incoming?**

All of these arrive with the `video-statistic-data-change` event, whose payload provides `data` and `type`. Inside `data` you'll find `fps`, `width`, `height`, `bitrate` and `avg_loss`, the last being packet loss. Direction is given by `data.encoding`, which is true for sent video and false for received video. The Zoom plugin for Claude combines width and height into one resolution string in its example:

```javascript
client.on('video-statistic-data-change', (payload) => {
  const { data, type } = payload;
  // data.encoding: true=send, false=receive
  console.log('Video stats:', {
    fps: data.fps,
    resolution: `${data.width}x${data.height}`,
    bitrate: data.bitrate,
    packetLoss: data.avg_loss,
  });
});
```